**Entry shape of `components` and what `name` means per type**

`components` in the Claude Enterprise Plugins API holds entries of the form `{"type", "name", "description"}` for the version members are served, or `null` when nothing was recorded. Entries are sorted by type in the order `skill`, `mcp_server`, `command`, `agent`, `hook`, `cli`, then by name. For `mcp_server`, `name` is the key in the manifest; for `hook`, the event it runs on; for `cli`, the executable's name. Those three types always carry a `null` `description`.